**A colleague said to send `max_tokens: 0` during long waits. Send it with what, exactly?**

Our data export runs long, and afterward the whole conversation misses the cache.

**Answer:** Send it with the previous request, meaning the one that Claude answered by calling the wait tool. With async tools on the Claude Messages API, no request is open while your application leaves the `wait` call unanswered, and a wait that lasts longer than the prompt cache's lifetime loses the cache. Resend that earlier request with `max_tokens: 0` before the cache expires, and the cache is kept. Some requests can't use `max_tokens: 0`, so check the prompt caching rules to confirm that yours can before you depend on this.